An analytics engineer supports colleagues whose setups differ. Some have a ready link to the warehouse, some only have a command-line tool, and a new hire has neither. He needs a rule for how the agent should run queries in each case.

The warehouse skill skeleton that Anthropic published on June 3, 2026, in "How Anthropic enables self-service data analytics with Claude," gives Claude a priority order:

```
1. **[Managed connection]** (if available): [query tool] / [schema tool]
2. **[CLI fallback]** (if installed): [default project, fallback project]
3. **Neither** — ask the user to authenticate, then stop
```

The brackets are placeholders for a company's own names. The managed connection, with its query tool and schema tool, comes first when available. The CLI is used next if it is installed. For the new hire, the instruction is to ask for authentication and then stop.